An in-memory token leaves no file to decode, so a Claude API workload using a token provider with Idira Secure Workload Access (SWA) checks its claims by fetching a JWT-SVID (identity token) and decoding that. Location matters: from a debug container or host shell outside the node group's policy, SWA returns no token. Point `SPIFFE_ENDPOINT_SOCKET` at the SWA Agent socket and use the Python library py-spiffe:

```bash
python3 - <<'PY'
import base64, json
from spiffe import JwtSource

with JwtSource() as source:
    svid = source.fetch_svid(audience={"https://api.anthropic.com"})
payload = svid.token.split(".")[1]
claims = json.loads(base64.urlsafe_b64decode(payload + "=" * (-len(payload) % 4)))
print(claims["iss"], claims["sub"], claims["aud"], claims["exp"] - claims["iat"])
PY
```